**Revoking the old MCP tunnel connect token: timing**

Revoking a connect token in Claude Enterprise ends its use by an MCP tunnel. The connect token is the credential that the tunnel client in a tunnel stack reads at startup, and an install of the stack disconnects when its token is revoked. During a token replacement, revocation therefore waits until the switch is complete: the old token stays active while each install moves to the new one, and the Owner revokes it only once no install uses it.